**Letter to a new finance analyst about our Claude cost figures**

Welcome aboard. Our Claude Console organization pulls its spending from `/v1/organizations/cost_report`, the cost endpoint of Anthropic's legacy Usage and Cost API. The monthly file comes from a request like this one:

```bash
curl "https://api.anthropic.com/v1/organizations/cost_report?\
starting_at=2025-01-01T00:00:00Z&\
ending_at=2025-01-31T00:00:00Z&\
group_by[]=workspace_id&\
group_by[]=description" \
  -H "anthropic-version: 2026-10-21" \
  -H "x-api-key: $ANTHROPIC_ADMIN_KEY"
```

First, mind the unit. Every cost is in USD but is written in cents, as a decimal string. If you see `"81240.5"`, read it as $812.405.

Second, know what the totals cover: token usage, web search and code execution. Priority Tier is billed under a different model and never reaches this endpoint, so please don't treat the file as including it.

Third, the `workspace_id` grouping is what lets us charge each team for its own workspace. The `description` grouping is optional and adds line-item detail. Rows whose `workspace_id` is `null` belong to the default workspace, so allocate them to whoever owns it.

Fourth, the figures are daily and follow UTC. No hourly option exists, a day isn't reported until it has finished, and the last day in any pull can still be short. Avoid closing a month on data fetched right after it ends.

When you want to change the tooling, the Claude Cookbook at platform.claude.com/cookbook has detailed implementations of cost attribution by workspace and of CSV export for finance teams. It also covers daily usage reports, cache efficiency and budget alerts.